**Who decides the order when Claude returns several tool calls at once: the API or my code? We mix custom tools with computer use.**

For your custom tools, your code decides. The Claude Messages API prescribes no execution order, so you can run calls concurrently, sequentially, or in a mix that suits the tools.

The computer use tool and the browser use tool are the exceptions. When Claude returns several of their member tool calls in one turn, known as a batch action, you must run them sequentially in the order they appear and stop at the first failure. The calls you didn't run still need a `tool_result` with `is_error: true`, and each of the two tools defines the exact text to return for skipped calls.